When a PR is opened, a code agent needs domain knowledge and instructions in order to review it. At Warp, the AI-powered terminal company, these come from a file instead of the raw prompt: the agent combines that file with context and writes its review. Warp calls the file the inner or base skill. It is one of two skills in Warp's self-improving agent architecture, paired with an outer or improver skill, and human feedback sits between them.